**What's the Sheconomy campaign actually trying to get people to do?**

Bulbul Gupta, CEO and President of Pacific Community Ventures, which supported the campaign, said in June 2026 that the goal is to get people who have never seen themselves as investors to reimagine what the world could look like if they used the economic power they already have. The emphasis is on activating women to see themselves as investors. According to Gupta, women owned 51% of U.S. assets in 2017, a first in the country's history, and they control more and more with the $53 trillion wealth transfer from boomers to Gen X and millennials. She added that Sheconomy's founder, Janine, runs a national network called Invest for Better.